**What is different about prompting Claude Opus 5?**

*I've used earlier Opus models for a long time and have my prompts tuned for response length and task scope. What should I expect to recheck on Claude Opus 5?*

Both things you tuned appear in Anthropic's guide "Prompting Claude Opus 5", which describes differences from prior Opus models. It treats response length and verbosity as one topic and written deliverable length as another. Task scope is paired with over-verification. The list is completed by user-facing progress updates, subagent control, and self-correction. Those six topics are what to review for Claude Opus 5, and the general techniques in "Prompting best practices" come after that model-specific reading.